Where do the tools for Claude's first session in a Slack channel come from? They come from the access that is attached to the channel, which is why the attachment follows immediately after the channel is set up with `enabled` (`Enabled` in C# and Go) equal to `true`. Claude Tag packages that access as a named set, and the name for such a set is a Bundle. Attach each Bundle that the channel needs. This applies to the Claude Tag API, which is a beta for Claude Enterprise organizations only.